Prompt injection, as defined in Anthropic's guide "Zero Trust for AI Agents," occurs when an external attacker inserts malicious instructions that cause an AI agent to follow the attacker's commands. The guide divides it into two forms according to how the instructions arrive. Direct injection comes through user input, and indirect injection comes through external sources that the agent processes.